**Q: We pushed `bootstrapUrl` to every Mac and PC through device management. Why don't fresh user accounts get Claude Desktop updates?**

On macOS and Windows, where machine-wide device management sets `bootstrapUrl` to a server of your own, Claude Desktop checks for updates only after it has applied a response from that bootstrap server in that OS user account. The bootstrap server is the endpoint that returns each user's configuration.

Two moments are affected: the first launch in each OS user account, and the time after you point `bootstrapUrl` at another host. In both cases the app gets no update until it applies a response, which takes a sign-in where your server asks for one. Once the checks have begun, signing out doesn't stop them.